A developer who skipped cost when setting up an eval with `/claude-api build-eval` can still bring in `cost_usd` afterward. This works because the runner, the program that executes the Claude app on each input, always saves `model` and `usage`, no matter which metrics were chosen. The initial choice settled only what gets shown in the report. That display setting is `perf_fields`, stored in `_state.json`.